**Q: I keep seeing "MCP" mentioned next to Claude. What is it, in plain terms?**

MCP stands for Model Context Protocol. It is a communication layer that supplies Claude with context and tools, and its purpose is to spare you from writing a lot of tedious integration code. A tool is a function that Claude can call to get something done, such as listing repositories on GitHub. Normally you would build each of those functions yourself. With the Model Context Protocol, specialized programs called MCP Servers handle that heavy lifting, and your application connects to them so that Claude can use what they provide.